**Code review question: our Claude agent has an allowlist of content block types to send back after each tool call. It includes `thinking`. Anything missing?**

Yes, add `redacted_thinking`. With tool use on the Claude API, every `thinking` block and every `redacted_thinking` block from the assistant turn has to go back exactly as received. A filter by block type that keeps one and drops the other changes the turn, and when the thinking blocks in a request don't match what the API returned, the request can fail with a 400 `invalid_request_error`.

While you're in that code, look for logic that discards blocks that appear blank. A block whose `thinking` field is empty must be resent too, unchanged.